**How do I apply for Anthropic's AI for Science credits? Is there someone to email?**

Applications to Anthropic's AI for Science Program go through an online form, titled "Application Form - Anthropic's AI for Science Program" and hosted on Google Forms:

https://docs.google.com/forms/d/e/1FAIpQLSfwDGfVg2lHJ0cc0oF_ilEnjvr_r4_paYi7VLlr5cLNXASdvA/viewform?usp=header

The form asks for details about your team and your research project. It is meant for researchers who are applying generative AI to scientific research and would like free API credits for that work. Filling it in does not guarantee credits, since Anthropic evaluates each submission before approving it.